**Q: I came across something called Crossbeam Skills while browsing Claude add-ons. What is it, and who is it meant for?**

Crossbeam Skills is a plugin listed in the Claude marketplace at claude.com/marketplace/plugins/crossbeam-skills. It supplies ready-made Claude Skills for two groups: partnership teams and go-to-market teams. Those skills draw on data from Crossbeam, such as partner overlap and ecosystem signals, and apply it to revenue work like account briefs and partner outreach. The marketplace listing for the plugin has an "Add to Claude" link and shows the skills that are included.